**Is there anything between "global" and "one specific region" for Claude on Google Cloud, or are those my only two options?**

There is a middle option. Claude Models on Google Cloud (Google managed) offers multi-region endpoints, which can send a request to any region within one broad geography:

| Region value | Geography | Host |
| --- | --- | --- |
| `"us"` | United States | `aiplatform.us.rep.googleapis.com` |
| `"eu"` | European Union | `aiplatform.eu.rep.googleapis.com` |

Multi-region is the fit when data residency must hold at the level of the US or the EU and you want more availability than one region provides. Pass the region value when you create the SDK client, or use the host in a cURL request. On Claude 4.5 and later models, these endpoints cost 10 percent more than global.